**A colleague sent me a list of Claude Code keyboard shortcuts, but one of them behaves differently in my IDE. Aren't they the same everywhere?**

Not quite. Claude Code shortcuts vary slightly by terminal and IDE, so a list that matches your colleague's setup may differ from yours in places. Press **`?`** inside a session and Claude Code shows the exact shortcuts for the terminal or IDE you are currently using. Treat a general list, with entries such as Shift + Tab for permission modes or Ctrl + O for the full transcript, as a starting point, and rely on the `?` output where the two disagree. Slash commands are listed separately through `/` or `/help`.